**Q: I'm generating Excel, PowerPoint and PDF files with Claude Skills and want to trim token usage. Beyond reusing containers, any tips?**

The Claude Cookbook's "Introduction to Claude Skills" (October 2025, Skills in beta) gives three more. First, set the version to `"latest"` for Anthropic skills, because it is automatically optimized. In the Python SDK's `client.beta.messages.create()`, that looks like this:

```python
container={"skills": [{"type": "anthropic", "skill_id": "xlsx", "version": "latest"}]}
```

Second, batch your operations by creating multiple files in one conversation when possible. Third, be specific, since clear instructions mean fewer iterations. A budget prompt that lists the income and expense figures, the formulas for totals and the chart type is an example of that kind of instruction.